The retail example of Anthropic's anthropics/commerce-agents repository has two surfaces. Its storefront searches, compares, plans, fills the cart, stages checkout, and keeps memory across restarts. Its merchant portal shows the morning digest and stages restocks, listing fixes, and promotions. Those staged changes are then applied from the preview card. Both surfaces work over one catalog for the demo store ACME.